A moving company's estimator emails the customer as soon as Claude returns well-formed JSON. Some emails go out with no truck route, because the route planner hadn't finished yet.

The estimator combines structured outputs with async tools on the Claude Messages API. The route call was answered with `status: "running"`, and Claude can end its turn while a call is still running. A JSON response therefore isn't always the final answer.

Either of two checks solves it. The schema can include a field that says whether the work has finished, and the app emails only when it has. Or the app looks at its own list of running calls before treating the response as final. That list has to live in the application, because the API doesn't report which calls are running. When the route is ready, it goes in a new `user` message.